**Time tracking in the Canopy build plan**

The Canopy build plan in Anthropic's archived riv2025-long-horizon-coding-agent-demo repository specifies time tracking for Canopy, a JIRA-like project management app. Users set a time estimate on an issue and log work to record time spent, using formats such as "2h 30m", "1d" and "3h". The remaining estimate is calculated. Total time on an epic is rolled up from its children, and time reports are available per issue, per sprint and per user.